**Anthropic's steps for PHI posted where Claude can read it**

Anthropic's steps for PHI posted where Claude can read it are the procedure to follow when protected health information (PHI) reaches a Slack channel where Claude Tag works. Follow them alongside your own incident-response, HIPAA, retention and legal-hold obligations. When you email Anthropic as part of those steps, leave the PHI itself out. Claude Tag, available on Team and Enterprise plans, is not a HIPAA-eligible service under Anthropic's Business Associate Agreement.